**Turning an event history into status badges**

A newsroom fact-checking tool restarts during a deploy and must redraw a badge and a progress line for each background check. The developer has fetched the session's past events and needs to know which ones matter.

The checks are workflow runs in Claude Managed Agents (beta), executions of programs that the agent writes, organized in phases. Two groups of listed events supply what the screen needs:

- **State:** `workflow_run.created`, `workflow_run.status_running`, `workflow_run.status_idle` and `workflow_run.status_ended`.
- **Progress:** `workflow_run.phase_started` and `workflow_run.phase_ended`.

Two cases need care. A run with no status event yet hasn't started running, so its badge should say so. A run paused after a `user.interrupt` might still show as running, which makes a "running" badge uncertain once an editor has interrupted the session. Asking the agent in a `user.message` to continue its runs covers runs that are waiting.